Watching an edit, changing it and exporting it can all happen inside a Claude chat, according to the marketplace listing for one AI video editor. The starting material may be clips, photos, recordings or a link, and the instruction is the user's own description of the video they want. The app that turns those inputs into an edit is Cardboard.